"Claude on Google Cloud", a Claude Academy course, has 9 quizzes in total. Each of its eight topic modules finishes with its own quiz, such as "Quiz on prompt evaluation" or "Quiz on agents and workflows", and the ninth is the "Final assessment quiz". The course outline ends with a completion badge, listed after that final quiz.